A news organization on Claude Enterprise ported its election-week monitor to newer endpoints. The monthly backfill needed no date changes, yet the per-minute chart request, which has no end time and reaches back five days, no longer meets the rules.

Both results follow from how the beta Usage and Cost Analytics API relates to the legacy Claude Enterprise reports. The date window is identical: the same earliest date, a 456-day lookback and a span of 31 days per request. The bucket rules are stricter. On `usage_report` and `cost_report`, `ending_at` was optional with `bucket_width`, and `1m` buckets could stretch to 31 days. Now any request with `time_bucket_width` must include `ending_at`, and `1m` buckets cover 24 hours at most. The fix is five one-day requests shaped like this:

```
starting_at=2026-11-02T00:00:00Z&ending_at=2026-11-03T00:00:00Z&time_bucket_width=1m
```